**My little shell pipeline keeps only the `data:` lines from the Managed Agents stream. Am I throwing away the event type?**

You still have it. The SSE (server-sent events) stream of a Claude Managed Agents session states each event's type twice: once on the `event:` line, and again as the `type` field inside the JSON on the `data:` line. A status event looks like this:

```
event: session.status_running
data: {"type":"session.status_running","id":"sevt_...","processed_at":"..."}
```

Since `session.status_running` is in both places, your code can branch on whichever one it kept. The same holds for `agent.message` and `session.status_idle`. The stream comes from `https://api.anthropic.com/v1/sessions/$SESSION_ID/events/stream`, opened with `curl -N` and the beta header `anthropic-beta: managed-agents-2026-04-01` along with the other common headers.